**Which latency metric should caching move?**

*Setting up dashboards before we enable prompt caching on the Claude API. Our calls carry a very long, unchanging product manual plus a short question. What do I watch?*

Watch time to first token (TTFT), the wait before the response begins. A call that reads the cache skips reprocessing the prefix, so TTFT falls on every such call. How far it falls depends on how much of the prompt is cached, and the saving grows with that share. Your shape, a long manual and a brief question, is the kind where the gain can be large. Actual seconds vary with model, workload, traffic load, time of day and network, so measure them.